Someone working in another window can learn that a background Claude Code session is waiting for input, has finished, or has failed without watching its row. Claude Code v2.1.198 added these alerts to agent view, the research-preview screen opened with `claude agents`. They were delivered through `preferredNotifChannel`, and agent view also fired the `Notification` hook, typed as either `agent_needs_input` or `agent_completed`.